The Prior Authorization Review Skill, part of Anthropic's Claude for Healthcare plugin, carries disclaimers that limit what its output means. It generates draft recommendations only, and the payer organization remains fully responsible for all final authorization decisions. Every AI-generated recommendation needs review and confirmation by appropriate professionals before it becomes a final decision. Users may accept, reject, or override any recommendation, with documented justification.